**Estimating the work: what Okta federation adds to an existing Python Claude client**

A developer with working Claude API calls in Python asks how much code changes when the service adopts Workload Identity Federation (WIF) with Okta. The work falls into three items, and the request code stays the same.

**Item 1: fetching the identity token (new code).** On AWS, Google Cloud or Kubernetes the platform would offer a token through a projected file or local metadata endpoint. With Okta, the service must call the token endpoint for a JWT and pass it to the SDK. In the listing below, `fetch_okta_token` is the function that does so, building its URL from `OKTA_ISSUER`.

**Item 2: constructing the client (changed code).**

```python
import os
import anthropic
from anthropic import WorkloadIdentityCredentials

client = anthropic.Anthropic(
    credentials=WorkloadIdentityCredentials(
        identity_token_provider=fetch_okta_token,
        federation_rule_id=os.environ["ANTHROPIC_FEDERATION_RULE_ID"],
        organization_id=os.environ["ANTHROPIC_ORGANIZATION_ID"],
        service_account_id=os.environ["ANTHROPIC_SERVICE_ACCOUNT_ID"],
        workspace_id=os.environ.get("ANTHROPIC_WORKSPACE_ID"),
    ),
)
```

**Item 3: configuration (new settings).** Besides `OKTA_ISSUER`, the code reads the rule, organization, service account and workspace IDs from the four `ANTHROPIC_` variables shown. Only the workspace ID goes through `os.environ.get`.

**Unchanged: the requests.**

```python
message = client.messages.create(
    model="claude-opus-5-6",
    max_tokens=1024,
    messages=[{"role": "user", "content": "Hello, Claude"}],
)
```

**If the estimate covers other languages.** The option that Python calls `identity_token_provider` is `identityTokenProvider` in TypeScript, `identityProvider` in PHP and `IdentityTokenProvider` in C#. Go uses `option.WithFederationTokenProvider()`, Java uses `IdentityTokenConfig`, and Rust uses `.identity_token()`.